A self-employed house painter knows that wealthy people have someone watching their finances and advising them, and he assumes that kind of help is out of his reach. Rocket Money's Rowan, a financial assistant built on Claude and reached by text, is a bet on changing that. Aaron Dignan, the company's VP of Product & AI, told Anthropic that technology over time brings to everyone what used to be exclusive to the 1%, comparing an Uber or Waymo ride to what was reserved for a celebrity 20 years ago. He wants a finance expert in everyone's pocket. The painter could text something like "How much did I spend on clothes last month, and was that a good idea?" Dignan said Rowan is for the many people who want to manage money well but lack the time, aptitude, or interest to sit in an app.